# How to install a Claude Code plugin straight from its git repository

This procedure works in a terminal session on Claude Code v2.1.337 or later. A plugin adds skills, agents, hooks and MCP servers to Claude Code on your machine.

1. **Read the code first.** Clone the repository and read the plugin's source. Claude Code installs from a git address without a confirmation step, so you get no later review screen.
2. **Check the address form.** Three forms work: a GitHub `owner/repo`, an `https://` clone URL without a username, or a `git@` address.
3. **Enter the command.** Type `/plugin install` yourself, then type or paste the address:

```text
/plugin install your-org/deploy-helper
```

4. **Handle the result.** If the repository holds one plugin, Claude Code installs it at user scope (enabled for you in every project on this machine) and runs `/reload-plugins`. If it holds several, you see their names and choose one:

```text
/plugin install <plugin>@<marketplace>
```

## When you already know the plugin's name

A related command names both the plugin and its marketplace, the catalog that lists it:

```text
/plugin install deploy-helper --marketplace your-org/plugins
```

It needs v2.1.275 or later. From v2.1.339 onward, typing it with a git address such as `owner/repo` also skips confirmation and installs at user scope. A confirmation of a marketplace you haven't added, followed by a choice of install scope in the plugin's details, appears on versions before v2.1.339, or when the source is a local path or a hosted `marketplace.json` URL.